`AnthropicVertex` in the Anthropic Python SDK creates a client for Claude Models on Google Cloud (Google managed). It takes a `project_id` and a `region`, and it authenticates with Google Cloud Application Default Credentials. This example uses the global endpoint and Claude Opus 5.6, which needs a project with data sharing turned on or zero data retention approved for that model.

```python
from anthropic import AnthropicVertex

client = AnthropicVertex(project_id="MY_PROJECT_ID", region="global")

message = client.messages.create(
    model="claude-opus-5-6",
    max_tokens=1024,
    messages=[{"role": "user", "content": "Hey Claude!"}],
)
print(message)
```